**Is there an Admin API call that emits a sample `external_storage.recovered` or `external_key.recovered`, so I can see one arrive?**

No. Neither family of events in organization webhooks (beta, Claude API) has a test event.

The `external_key.*` events concern customer-managed encryption keys, and they start only when your key management service (KMS) really refuses Anthropic's use of a key. The `external_storage.*` events concern customer-owned storage buckets, and only Anthropic's daily bucket check starts them.

A recovered event also follows a real failure. `external_key.recovered` is triggered when the key works again on a later use, after Anthropic sends `external_key.failed`. `external_storage.recovered` is triggered when the bucket passes a check again, after Anthropic sends `external_storage.failed`.